# Troubleshooting system messages in the TypeScript Agent SDK

**A message with `subtype: "session_writes_lost"` appeared.**
This is `SDKSessionWritesLostMessage`, available with Claude Code v2.1.317 or later. The disk or disk quota was full, so Claude Code couldn't save something. `error_code` is `"ENOSPC"` or `"EDQUOT"`. The `lost` array says what went unsaved: `"transcript"` for part of a session transcript, `"global_config"` for changes to `~/.claude.json`, or both. When present, `transcript_session_ids` names the sessions whose transcripts lost lines. Free up space before the next run.

**A setting seems to be ignored.**
Look for an `SDKInformationalMessage` (`subtype: "informational"`) warning with the `tag` value `settings_not_in_effect`. It signals that settings from your app, or from a user, project or local file, failed to load or were skipped, and its `content` lists the steps to take. It needs TypeScript Agent SDK v0.3.330 or later. The absence of the warning doesn't prove the settings are valid, because not every invalid value triggers it.

**The client reports a worker exit right after resuming a session.**
A resumed session replays earlier `SDKWorkerShuttingDownMessage` instances (`subtype: "worker_shutting_down"`). Ignore the replayed ones and act on the message only when streaming live. In a live stream it marks graceful worker teardown, and its `reason`, a short snake_case string that the host CLI sets, such as `"host_exit"` or `"remote_control_disabled"`, lets a remote client explain the exit without waiting for a heartbeat timeout.

**No plugin installation progress shows up.**
`SDKPluginInstallMessage` (`subtype: "plugin_install"`) is emitted when `CLAUDE_CODE_SYNC_PLUGIN_INSTALL` is set. With it set, you can follow marketplace plugin installation before the first turn. `started` and `completed` open and close the overall install, while `installed` and `failed` describe one marketplace each and include its `name`.